Customer records at a distribution company sit in an old system with duplicate entries and fields that don't line up with the new one. The data lead dreads finding out after the move that thousands of rows landed in the wrong place. Tessera AI, a product powered by Claude on the Claude Marketplace, lists a capability for this called "Move data without surprises." It automates three steps: mapping, which matches data between systems; cleansing; and validation. Governance and audit trails are built in. For the data lead, automated cleansing and validation speak directly to the duplicates and mismatches, and an audit trail would leave a record of the work to look back on afterward.